**Certificate renewal across Docker Compose hosts: two cases**

Certificate renewal for a Claude Enterprise MCP tunnel on several Docker Compose hosts follows one of two paths, set by the issuer of the server certificate.

- **Setup issues it:** only the first host (the one set up first) renews it, about every 60 days, and the new certificate must be copied to each added host.
- **You issue it:** renew your server certificate on each host.